A presentation designer checking her team's funding slide wants each brand mark in that company's own color, with no white box behind it.

The `simpleIconToPng` function in S&P Global's funding-digest skill does both. It takes an icon from the `simple-icons` npm package, which carries the SVG markup in `icon.svg` and the brand's official color in `icon.hex`:

```javascript
const sharp = require('sharp');

async function simpleIconToPng(icon, outputPath) {
    const coloredSvg = icon.svg.replace('<svg', `<svg fill="#${icon.hex}"`);
    await sharp(Buffer.from(coloredSvg))
        .resize(128, 128, { fit: 'contain', background: { r: 255, g: 255, b: 255, alpha: 0 } })
        .png()
        .toFile(outputPath);
}
```

Replacing `<svg` with `<svg fill="#${icon.hex}"` applies the brand color. The `sharp` package then resizes the image to 128×128 with `fit: 'contain'`, sets the background to alpha 0 so that it is transparent, and writes a PNG to `outputPath`.